**Keeping Zapier credentials out of the chat transcript**

An authorization code or callback URL pasted into a conversation places a credential in the transcript. For that reason, a broken redirect page during Zapier authorization is never solved by having the business owner copy either value to Claude. The owner instead goes to the connector's own settings page and tries again from there. This handling is prescribed in `use-zapier.md`, the Zapier reference file of the build-connector skill in Anthropic's small-business plugin.